**How to write a limitations note for a dataset of local session transcripts**

Anyone who passes along local session transcripts from the Claude Compliance API should attach a short note, because readers may take the stand-ins in a transcript for real content. Local sessions are those that run on users' machines.

**Step 1: state which products the dataset can contain.** Check whether HIPAA readiness is enabled for the organization. If it is, the Compliance API omits local sessions from all products except Cowork and Claude Code, and the note should name those two as the whole scope.

**Step 2: explain the placeholder blocks.** Session transcripts never include images or other binary content. A local transcript puts a placeholder `text` block in the position where such content was omitted. A reader counting text blocks or measuring message length needs to know that some blocks were written by neither the user nor the assistant.

**Step 3: explain the marker message.** The system prompt of a local session is not disclosed. A marker message appears instead, and it should not be quoted as the instructions that the session ran under.

**Step 4: warn about citations.** In local session transcripts, `text` blocks come without citation metadata. Its absence says nothing about whether the session originally had citations.

A finished note might read:

> These are local session transcripts exported through the Compliance API. Images and other binary content are replaced by placeholder `text` blocks. The system prompt is replaced by a marker message. Citation metadata is not included.

Add a sentence on product scope when step 1 applies.